When Claude Agent SDK requests on a Claude Pro, Max, Team, or Enterprise plan stop partway through a billing cycle, one explanation is a spent allowance combined with usage credits being off. In that state requests resume when the allowance refreshes. With usage credits enabled, the extra usage would instead continue and be charged to them at standard API rates. The allowance in question is the Agent SDK monthly credit, offered from June 15, 2026.